`extra_body` and the batch `params` dict are the two routes for a retained `temperature`, `top_p` or `top_k` on the `anthropic` Python SDK 1.x. Ordinary calls use `extra_body`, whose contents are merged unchanged into the request JSON. A request inside `messages.batches.create()` simply leaves the key in its `params`, which the SDK forwards. Either route is meant only for code that sends API version `2023-06-01`, pins a model that accepts the setting, and depends on it.

```python
client.messages.create(..., model="claude-sonnet-4-6", extra_body={"temperature": 0.2})
```